**Claude Opus 5 review pipeline: find, then filter**

Claude Opus 5 suits a code review setup with two separate steps. In the first, the prompt asks the model to report everything it finds. In the second, a separate pass filters those results. The split avoids a risk in restrictive prompts: given wording such as "be conservative" or "only report high-severity issues," Claude Opus 5 might follow the instruction literally and report less. Any narrowing of the list therefore belongs in the later pass.